A default auto-compact window of 1M that holds only until the conversation's next compaction is what Claude Code applies in one particular situation on current native 1M models such as Sonnet 5 and later, where `auto` is normally 400K. The situation is a session that begins by reopening a conversation already longer than 400K tokens, for example one started with `claude --resume`.